**Once claude-code-action is wired into our repo, is there anything I need to keep an eye on, usage-wise?**

Watch token usage. Among its best practices, the FAQ for the Claude Code Action (Anthropic's GitHub Action that brings Claude Code to pull requests and issues) recommends monitoring how many tokens Claude uses, and the stated reason is to avoid hitting API limits. Remember that the action has two modes. With a `prompt` input it runs in automation mode and executes immediately, without waiting for anyone to mention @claude. Without a `prompt` input it runs in interactive mode and waits for @claude mentions in comments.